Organizing website visitors into lists and labeling them with tags through Claude calls for tools that create, fill and remove those groupings. Lists are made with `create_list`, removed with `delete_list`, and filled through `add_company_to_lists` and `add_contact_to_lists`. Tags are handled by `create_tag` and `delete_tag`, while `assign_tags_to_company` puts them on a company. All seven belong to the Leadfeeder connector in the Claude marketplace.